An internal assistant that gives one VPN setup procedure on Monday and a different one on Friday has a content problem, even if both replies are neatly formatted. The fix is to have Claude work from one unchanging body of information, so that each response rests on the same material. Anthropic recommends this for any task that depends on consistent context, such as a chatbot or a knowledge base. The technique is called using retrieval for contextual consistency.